**The TRES feedback skill sends part of my chat along with the report. Can I see that part first?**

Yes. Before anything is submitted, the `tres-request-skill-update` skill of the TRES Finance plugin for Claude Code tells Claude to show you the conversation excerpt along with the feedback preview. The excerpt is the scoped and redacted portion of your session that is passed as the `conversation` argument to the `save_ai_conversation_feedback` TRES MCP tool. The skill gives its reason for showing it: "This gives them informed visibility into what leaves their machine." Claude then asks whether you want to change anything and submits only after you explicitly confirm.